How long can a Claude Enterprise organization fetch the transcript of a Claude Code session that ran on someone's machine? With HIPAA readiness enabled, the answer is 30 days. With a finite custom conversation retention period set, it is that period, and by default it is 6 years. These are the retention terms for transcripts returned by the Compliance API local session endpoints.